After a merger, a fleet-maintenance software company has one team on Claude Platform on AWS and another on Claude Models on Google Cloud (Anthropic managed). A prototype built on the Claude API packages the firm's work-order format for Claude, and each team wonders whether it will get a reduced version.

The package is an Agent Skill, a set of instructions and optional resources that Claude loads on demand. Its availability is identical on all three platforms: the Messages API and Managed Agents both support Skills, on all models. Messages API callers list `type` and `skill_id` in `container.skills` and include the code execution tool. Managed Agents users attach skills in the agent's `skills` array or mount a GitHub repository on the session.

Access control deserves a separate look on Google Cloud. An IAM role applies to every workspace in the project, so separate access to Skills requires separate projects.